Order matters in the code that handles a Claude API reply to a support ticket. Looking for `<summary>` and `<intent>` tags only makes sense when the text is complete, and a request that Claude declined doesn't come back with complete text. So the classifier first asks whether the request was declined and reads the content afterward. Anthropic's deployed Python example halts with an error message at that point. The condition it tests is the response's `stop_reason` field, compared with `"refusal"`:

```python
if message.stop_reason == "refusal":
    raise RuntimeError("Claude declined to classify this ticket.")
```